**What does "Showing fewer prompt suggestions · use one to bring them back" mean?**

*This popped up in Claude Code today. I assumed I was being throttled for using too much.*

Heavy usage isn't what triggers it. The notice `Showing fewer prompt suggestions · use one to bring them back` appears because you left many suggestions in a row unused, so Claude Code began offering its proposed next prompts less often.

Two things restore the usual frequency. The first is to use a suggestion: press `Tab` or `Right arrow` to place it in the prompt input, then `Enter` to submit it. The second is to set the environment variable `CLAUDE_CODE_ENABLE_PROMPT_SUGGESTION` to `true`:

```bash
export CLAUDE_CODE_ENABLE_PROMPT_SUGGESTION=true
```